A florist wants to know roughly how much to send the government each quarter, and her accountant has one condition: she must be able to see how the number was built so she can correct it. A bare total would not let her do that.

Anthropic's Small Business plugin, in the GitHub repository anthropics/knowledge-work-plugins, includes a skill called tax-season-organizer. The skill carries a reference file, `calculation-assumptions.md`, which documents the math and assumptions behind quarterly estimated tax calculations. It instructs Claude to always surface those assumptions in the output so the accountant can adjust them. The florist's estimate should therefore arrive with its premises written out, such as the business type assumed and the income tax rate applied. The plugin states that it does not provide tax advice and that its outputs should be reviewed by the owner and, where appropriate, a qualified professional.